`web_fetch` and other server tools (tools that the Claude API executes itself) can be left pending when a response ends. The API runs such a pending call at the start of your next request. That timing holds in two cases: after a response that stopped with `pause_turn`, and after a response that mixed server and client tool calls and stopped with `tool_use`. Keep the pending tool defined in `tools` on that next request, or the API returns an error.